While reading logs, Tomás, a site reliability engineer at a game studio, finds this line: `exited, but a process it started still has the hook's stdout or stderr open`. Some output follows it and then stops.

The line comes from the orchestrator of a Claude Code self-hosted environment, a public beta on Team and Enterprise plans. The orchestrator runs the `spawn-runner` hook to start session runners on demand. His hook left a background process attached to its output streams, and the orchestrator logs that line about a second after the hook exits. It then logs up to 64 KB more under `[runner:hook:spawn-runner:after-exit jti=<order id>]` and drops the rest. Once the orchestrator exits, the process's writes to those streams fail. Redirecting the process to a file that the hook's user can create avoids this:

```bash
your-background-command >> "$HOME/claude-runner.log" 2>&1 &
```